**The `data_room/docs` folder**

`data_room/docs` is the folder of fetched documents in the knowledge-wiki quickstart (anthropics/claude-quickstarts), and it must be emptied before fetching a different tier, a tier being one of the quickstart's sized sets of SEC filings. There are two reasons. The wiki build reads whatever is in the folder, and the fetch script, `fetch_data_room.py`, stops if it finds another tier's files there.

```bash
python3 fetch_data_room.py --tier=core
# empty data_room/docs before the next command
python3 fetch_data_room.py --tier=quickstart
```